`ANTHROPIC_IDENTITY_TOKEN_FILE` tells the Anthropic SDK where on the filesystem to find the identity provider's JWT for Workload Identity Federation (WIF). The SDK opens the file again for every exchange, which keeps projected tokens current as they rotate on disk. The alternative, `ANTHROPIC_IDENTITY_TOKEN`, contains the JWT string itself and suits platforms that inject the token as an environment variable rather than a file. One of the two is required for the direct environment-variable path.

```bash
export ANTHROPIC_IDENTITY_TOKEN_FILE="/var/run/secrets/anthropic.com/token"
```